A company with several Anthropic organizations has to pick the right one when it links an AWS account or Google Cloud project for Claude requests carrying end customer user profile IDs. The choice deserves care, since the company can't unlink afterward on its own and may lose access the account or project already held, such as a data retention exemption. Where such access exists, the Anthropic account team is consulted first. The correct organization to link to is whichever one creates the user profiles, and only that one.